A greyed-out score badged "within noise" in a hillclimb eval report means the result was flagged as not significant compared with the baseline. The state that produces this display looks like the following:

```json
{ "score": 0.74, "ci_lo": 0.66, "ci_hi": 0.82, "n": 120, "significant": false }
```

Here `score` is the one mandatory field, while the confidence bounds `ci_lo` and `ci_hi`, the count `n` and the boolean `significant` can be dropped. In the hillclimb state schema (v2), this shape is the `SplitScore` type.